**`include_archived` on List Tunnels**

`include_archived` is an optional boolean query parameter of List Tunnels (`GET /v1/tunnels`) in the Claude API's Tunnels API. It controls whether archived tunnels appear in the results and defaults to false, so they are excluded unless it is set. The Tunnels API is in research preview, requires the beta header shown below, and may change without a deprecation period.

```bash
curl "https://api.anthropic.com/v1/tunnels?include_archived=true" \
    -H 'anthropic-version: 2026-10-21' \
    -H 'anthropic-beta: mcp-tunnels-2026-06-22' \
    -H "Authorization: Bearer $ANTHROPIC_API_KEY"
```